**I remember MCP tool search being off whenever Claude Code goes through a proxy via `ANTHROPIC_BASE_URL`. Is that still how it works?**

That was the behavior before v2.1.304, when tool search stayed off behind a gateway unless `ENABLE_TOOL_SEARCH` was `true`, `auto`, or `auto:N`. From v2.1.304, pointing `ANTHROPIC_BASE_URL` at an LLM gateway leaves tool search on by default, so MCP tool definitions are deferred until Claude needs them.

This puts a requirement on the gateway. Requests from Claude Code contain `defer_loading` tool fields and `tool_reference` blocks, and Claude Code counts on the gateway to pass both through together with the `anthropic-beta` header.